**Three budget requests, three different settings**

At a kitchen appliance maker, one platform engineer gets three messages. The CFO wants a total ceiling, a product manager wants the recipe assistant capped, and the marketing group wants an allowance that it can't exceed. All of them use Claude Models on Google Cloud (Anthropic managed), where the right limit depends on whose spending is restricted.

- **The whole organization:** set **Monthly spend limit** in the Claude Console.
- **The recipe assistant:** set a limit on its workspace. Any workspace can have one except the Default Workspace.
- **The marketing group:** give it a separate Google Cloud project and set a limit on that project's Anthropic organization. A workspace limit falls short, since IAM roles granted on a project open all of its workspaces.

Limits are set at `platform.claude.com/spending/spend-limits`. When one is reached, requests return the spend limit error, possibly after a delay of a few hours.